**A launch script that retried with older models by hand**

Felix wrote a wrapper for his nightly documentation job. It starts Claude Code with `--model default`, watches for an error saying that the model isn't available, and then relaunches with an older model name.

Claude Code now covers that case itself. Version 2.1.332 (November 25, 2026) changed `--model default`, and a Default pick when choosing a model, to move to an older model when the default model isn't available, instead of stopping with an error. Felix can keep the plain launch:

```bash
claude --model default
```

One limit applies. In auto mode, where safety checks judge commands, Claude Code moves only to a model that auto mode accepts. On Microsoft Foundry, the same release also made these step-downs stop above Claude Sonnet 4, Opus 4 and Opus 4.1, which count as retired.